**Q: Found `paste-cache/`, `uploads/`, and `session-env/` under `~/.claude/`. No idea what they're for. What do I give up by clearing them?**

These are Claude Code application-data directories that you can delete yourself, and each one supports something specific:

| Delete | You lose |
| - | - |
| `~/.claude/paste-cache/` | Pasted text in recalled prompts |
| `~/.claude/uploads/` | Attachments that past Remote Control sessions refer to by path |
| `~/.claude/session-env/` | Environment variables that hooks saved for each session through `CLAUDE_ENV_FILE` |

Hooks are your scripts that Claude Code runs at specific points in a session, so `session-env/` matters when your hooks save variables through `CLAUDE_ENV_FILE`. Likewise, `uploads/` matters when you still want attachments from earlier Remote Control sessions.